"What stops a modified copy of our app from calling Claude?" asks the product lead of a used-car inspection checklist app, which has no server to screen callers. With App Attest authentication in Claude for Foundation Models (Swift, beta, OS 27 betas), every installation must show through Apple's service that it is a genuine, unmodified build of the registered app.

The first time the app uses Claude on a physical device, it requests a challenge from Anthropic, attests the device with Apple's `DCAppAttestService`, and exchanges the verified attestation for a short-lived access token. Usage on that token is billed to the team's workspace. The package carries out the whole exchange and asks for new tokens when old ones expire, so the team writes no attestation code, only this:

```swift
ClaudeLanguageModel(name: .sonnet5, auth: .appAttest(clientID: "clid_..."))
```

Requests must go to `api.anthropic.com`, and the Simulator can't attest.